**Fetching a single Zoom contact group is listed under the write scope**

Retrieving one contact group looks like a read, yet `classic-scopes.md` in the Zoom plugin for Claude lists the "Get a contact group" API under `contact_group:write:admin`. That classic OAuth scope also covers creating, updating and deleting a contact group, adding members and removing members. Only the two listing calls, one for contact groups and one for a contact group's members, appear under `contact_group:read:admin`. Both scopes belong to the IM Group category.